Dana's Python batch script prints "Execution failed" as she intended, then crashes with a traceback a moment later. On another day it crashed without printing anything.

Both outcomes are expected with the Claude Agent SDK. A single-shot `query()` raises in Python (and throws in TypeScript) after yielding an error result, such as a result message with subtype `error_during_execution`. A failure to start or reach the Claude Code process yields no result message at all. She needs the subtype check and a try/except (try/catch in TypeScript) around the loop:

```python
try:
    async for message in query(prompt="Process data", options=options):
        if (
            isinstance(message, ResultMessage)
            and message.subtype == "error_during_execution"
        ):
            print("Execution failed")
except Exception as error:
    print(f"Session ended with an error: {error}")
```

Here `options` is her `ClaudeAgentOptions`. MCP (Model Context Protocol) tool servers that fail to connect don't raise, so they need a status check on the `init` message.